`resources` is an attribute of the `anthropic_beta_deployment` resource in the Anthropic Terraform provider, where a deployment binds an agent to what it needs to run autonomously. The nested schema of `resources` has three optional attributes. `file` refers to a previously uploaded file, `github_repository` describes a GitHub repository to clone, and `memory_store` attaches a memory store by its ID.

```terraform
file              = { file_id = "<file_id>" }
github_repository = { url = "https://github.com/<owner>/<repo-name>" }
memory_store      = { memory_store_id = "memstore_..." }
```